**Q: I've built plenty with ordinary tools on the Claude API. Is there a separate set of rules to learn for when Claude calls tools that come from a remote MCP server?**

There isn't. After a remote MCP server is connected through the MCP connector, the Claude API feature for reaching third-party remote MCP servers, its tools have the same triggering behavior as any other tool available to Claude. Triggering behavior means how and when a tool ends up being used. What you know about that from ordinary tools carries over to remote MCP tools. The part that differs is setup: each server has its own documentation and connection instructions, and you need the necessary authentication credentials to connect.